A craft brewery's developer overwrote the token that Claude uses from Slack to query the fermentation-monitoring service, and changed the allowed URL paths in the same edit. She hopes the change history kept the old values.

It didn't. In Claude Tag, whose API is in beta for Claude Enterprise organizations only, these edits produce credential events (`ccr_agent_proxy_credential_` names) and rule events (`ccr_agent_proxy_rule_` names) in the Activity Feed while the Compliance API is on. Neither kind ever holds a secret, and neither holds the text of a path prefix or path pattern. Created and updated rule events have a `path_pattern_count` field, which is only a number.

The feed tells her that something changed and gives the IDs involved. For the current path text, she reads the credential or the domain entry. The paths of a read-only credential appear only in claude.ai.